**Q: Subbly plugin for Claude: what's included?**

The Claude marketplace listing for Subbly Ecommerce Toolkit shows six components under "What's included":

- `subbly`, the starting point for any Subbly task
- `subbly-cart-and-checkout`, for writing storefront cart and checkout code
- `subbly-catalog`, for creating and changing what the store sells
- `subbly-coupons`, for coupons and discount codes
- `subbly-customers-and-orders`, for customers, orders and billing
- `subbly-store-insights`, for answering business questions from live store data without changing anything

Together they make up the plugin, which connects an AI assistant to the Subbly ecommerce platform.